Before a meteor shower brings a rush of users, the two founders of a stargazing-guide app split their chores on Claude Platform on AWS. One will watch consumption and spending through the night. The other will ask for more throughput and put a ceiling on the month's charges.

The Claude Console has two roles, chosen at sign-in from the AWS Console, and the chores map onto them. **Developer** grants read access to usage, cost, and rate limit information, which is all that the night watcher needs. **Admin** grants every Console page and setting available for Claude Platform on AWS.

The second founder has to sign in as Admin for both tasks: requesting higher limits on the **Rate limits** page with the **Request higher limits** button, and setting monthly limits for the organization and its workspaces on the **Spend limits** page.